Halfway through a gardening app, a developer decides Claude should keep records of each user's plants and watering habits. He drafts a tool called `plant_notes` and begins sketching a JSON schema with fields for file names and text.

Claude Platform already supplies this capability as the memory tool, which lets Claude save files under `/memories` and read them in later sessions. Because Anthropic provides the tool, the developer writes no input schema for it. Its complete configuration is one object in the request's `tools` list:

```json
{"type": "memory_20250818", "name": "memory"}
```

The name cannot be customized: `name` must be exactly `memory`, so `plant_notes` has to go. What remains for the developer is the client-side handler that performs each requested operation and rejects paths outside `/memories`. The memory tool works with all Claude 4 and later models.